# How to gate a refund tool when you use async tools

This guide is for applications on the Claude Messages API that use async tools, where a slow call gets a `tool_result` with `status: "running"` and its outcome is sent later. The scenario is a refund that needs approval first.

**1. Expect the risky call to come early.** Claude doesn't stop while an async call runs. If the approval request is still running, Claude can call the refund tool before anyone has approved.

**2. Keep approval records that only the approver fills.** Write to them from the approver or the checking system directly. Nothing that Claude sends, and no text that a tool passes along, should create an approval record.

**3. Give the tool an ID and nothing else.** An `issue_refund` tool accepts only the refund's ID. Values such as a payee, an address or a URL are looked up in your own records. Where a lookup doesn't fit, check the value against a list that you maintain. Never use such a value directly from Claude's call.

**4. Refuse when there's no approval.** The function behind the tool looks for the approval of that refund. If it finds none, it answers with `status: "failed"`:

```python
def issue_refund(refund_id):
    # approvals, refunds and pay are your application's own code
    if not approvals.is_approved(refund_id):
        return "failed", "No approval is recorded for this refund."
    refund = refunds.get(refund_id)
    pay(refund.payee, refund.amount)
    return None, "Refund issued."
```

The Python function returns a status and a text. When the status is `"failed"`, your loop sets it as `status` on the `tool_result` block. Leave `is_error` off that block, because a block can't carry both fields.